**I've never added push notifications before. If I point Claude at my project with the OneSignal plugin installed, what actually happens, step by step?**

The OneSignal plugin for Claude Code begins by detecting which platform your project uses, so you don't have to identify it yourself. It then installs the OneSignal SDK and initializes it in your app. After that comes the setup of your push credentials, for example an Apple APNs key or a Firebase Cloud Messaging service-account file. The final step is proof: a real test notification is sent to your device to show that the integration works. Each file change along the way appears as a diff for you to approve first.